**Reading `'server' has invalid keys: {setting}`**

`'server' has invalid keys: {setting}` names, in place of `{setting}`, a configuration entry that the release you're starting doesn't have. When self-hosted Claude Managed Agents logs it, delete that setting and run the same command again. If you deploy on Kubernetes, you'll find the settings under `server.config` in the server values file.